By round eight, the system prompt of a server-log analysis assistant has doubled in length. No single addition looked wrong at the time, yet much of the new text says things like "be careful" and tells Claude nothing it can act on.

Eval hill-climbing, the loop of changing a Claude-powered app and re-running a fixed eval, handles this with a de-fluff pass on each proposed change before it is applied. The pass cuts three kinds of text: platitudes, restatements of default behavior, and advice with no operational content, such as "be careful" or "think step by step". A concrete rule about which log lines to quote stays. The pass is repeated every round, not saved for a final cleanup, because filler accumulates one reasonable-sounding sentence at a time.